Two copies of the same shape live in a wine shop's TypeScript code: the JSON schema that Claude must follow when reading supplier emails, and a hand-written interface for the result. They keep drifting apart. With structured outputs in the Claude TypeScript SDK, the interface is unnecessary if the schema is written in the code. Declare the schema given to `jsonSchemaOutputFormat()` with `as const`, and TypeScript infers the type of `parsed_output`, the parsed response, from it.

```typescript
import { jsonSchemaOutputFormat } from "@anthropic-ai/sdk/helpers/json-schema";

const client = new Anthropic();

const response = await client.messages.parse({
  model: "claude-opus-5-6",
  max_tokens: 1024,
  messages: [{ role: "user", content: "Extract the offer: Our Rioja is back in stock." }],
  output_config: {
    format: jsonSchemaOutputFormat({
      type: "object",
      properties: { wine: { type: "string" }, in_stock: { type: "boolean" } },
      required: ["wine", "in_stock"],
      additionalProperties: false
    } as const)
  }
});
// response.parsed_output: { wine: string; in_stock: boolean } | null
```

The inferred type includes `null`. A schema that is imported or generated gets no such inference, and its `parsed_output` is typed as `unknown`.